**`reason_code` is not a closed set for your client**

`reason_code` (`reasonCode` in Java and PHP, `ReasonCode` in C# and Go) accompanies an `ask` or `deny` outcome under the `auto` permission policy in Claude Managed Agents (beta), with values such as `high_risk` and `indeterminate`. Your client should tolerate a code it does not recognize instead of failing. The same goes for `type` in a tool-use event's `evaluation` object, which names the policy that produced the outcome: handle an unfamiliar value there too.